**Q: Terraform shows `*.example.com` in the allowed hosts of one of our Anthropic vault credentials. I take it that covers `example.com` too?**

It doesn't. In the `anthropic_beta_vault_credentials` data source of the Anthropic Terraform provider (`anthropics/anthropic`, public beta), `networking.limited.allowed_hosts` sits under `items.auth.environment_variable` and lists the destination hosts of the outbound requests that the credential's secret is substituted into. An ordinary entry matches the request host exactly. A wildcard entry such as `*.example.com` matches any subdomain of `example.com` but not `example.com` itself. So a request whose host is `example.com` is matched by an exact `example.com` entry and not by the wildcard entry.